# How to Trace Calls Made to the Compliance API

The Claude Compliance API logs its own traffic: every request automatically generates a `compliance_api_accessed` activity. These steps show how to read those records alongside review case closures.

**1. Filter the feed.**

```http
GET /v1/compliance/activities?activity_types[]=compliance_api_accessed&activity_types[]=compliance_review_case_responded
```

Keep paging until `has_more` is `false`, because a page can hold fewer than `limit` activities while more remain.

**2. Match a logged request to a call.** `request_id` is the identifier that the response returned in its request-id header. The record also gives `request_method` ("DELETE", "GET", "POST", "PUT" or "unspecified"), the HTTP `status_code`, the `url`, and an optional `request_body` holding the serialized JSON body.

**3. Handle generated file IDs.** `url` is the full requested URL, query string included, with one substitution. A generated file's ID is replaced with `claude_gen_file_redacted.{chat ID}.{hash}`, where the hash is the hex SHA-256 of the whole `claude_gen_file_` ID. To test whether a known file appears in a record, hash its ID in Python:

```python
import hashlib

def mentions_file(activity: dict, file_id: str) -> bool:
    digest = hashlib.sha256(file_id.encode()).hexdigest()
    return digest in activity["url"].lower()
```

A `False` result is not conclusive. The hash, or both the chat ID and the hash, are left out when they cannot be read from the ID that was sent.

**4. Read review case outcomes.** When a customer's response closes a review case through the Compliance API, the feed records `compliance_review_case_responded`. Its `case_id` begins with `rvc_`, and `determination` states the customer's overall conclusion as "violation", "no_violation" or "unspecified", or null if the response offered none.